A Linux computer running a Claude Desktop version older than 19.28495.0 can reject an entire managed settings file because it contains one of four renamed keys, and such versions on any platform read only the old names. From 19.28495.0 on, old and new names both work. Claude Desktop v19.56994.1, dated 2026-12-22, switched the policy templates, the settings reference, and the macOS and Windows exports of the Setup window to the new names. `coworkEgressAllowedHosts` became `allowedEgressHosts`, `coworkSessionRetentionDays` became `taskSessionRetentionDays`, `coworkVmDiskSizeGB` became `workspaceVmDiskSizeGB`, and `coworkVmIpv6Enabled` became `workspaceVmIpv6Enabled`.